`async_mcp_tool`, `BetaMcp.ListToolsAsync` and their counterparts share one purpose: converting Model Context Protocol (MCP) tools into Claude API tools for the Anthropic SDK's tool runner, which executes tools automatically. Their arguments differ by language.

| SDK | Call | Takes |
| --- | --- | --- |
| Python | `async_mcp_tool(tool, mcp_client)` | One tool, client |
| C# | `BetaMcp.ListToolsAsync(mcpClient)` | Client only |
| TypeScript | `mcpTools(tools, mcpClient)` | Tools, client |
| Go | `mcp.NewBetaTools(tools, session)` | Tools, session |
| Java | `BetaMcp.mcpTools(tools, mcpClient)` | Tools, client |
| PHP | `BetaMcp::tools($tools, $mcp)` | Tools, client |
| Ruby | `Anthropic::Mcp.tools(tools, mcp_client)` | Tools, client |